An e-commerce manager is browsing a sock company's ads in Meta's public ad archive and pastes the whole address from her browser into the chat, asking Claude to add that brand.

The QuickDesign skill tells Claude not to pass that link on as it stands. Giving a full Meta Ad Library URL to `quickdesign spy add` has been observed to create garbage entries in Spy Brands, QuickDesign's competitor ad library, in which the URL itself becomes the brand's slug. The cause is the `extractPageId()` parser in QuickDesign's backend, the BFF, which doesn't cleanly extract `view_all_page_id` from query strings.

The workaround is to parse out the `view_all_page_id=...` value manually and pass only the numeric ID to the CLI. For a URL containing `?...&view_all_page_id=155577444523958`, the call, once the user has confirmed the add, becomes:

```bash
quickdesign spy add 155577444523958
```